A legal operations lead at an apparel company wants new marks to reach the renewal tracker without retyping, and asks whether the tracker can also submit the declarations itself. The portfolio skill in the ip-legal plugin of Anthropic's claude-for-legal repository covers the first wish but not the second.

It receives new asset records from three places: prosecution skills, when an application is filed or a mark clears; clearance skills, when a mark is adopted and a filing is queued; and assignment recordals. In the other direction, it sends "file §8 now" triggers to the attorney, where §8 is a trademark declaration that requires use of the mark. The trigger tells the attorney the deadline and what to bring. The skill does not file anything, and every action it surfaces is for the attorney or foreign associate to execute.